An old claude.ai/u/ link that has stopped working, with no redirect, is what happens after Anthropic changes a Claude username, and the owner should share the new profile link instead. A profile that has gone private and lost its name, bio, links, and collections, with the uploaded photo still on the account, is the result of Anthropic removing a username. Anthropic can also reassign usernames, alter or delete parts of a profile, or turn it off, for instance after a rule violation. These actions apply to Claude profiles, a beta feature on Ultra plans.